Content drawn from outsider documents leaves the tier that reads them in a single form: length-capped JSON that has been checked against a schema, with `scripts/validate.py` doing the checking. This rule governs the `reader`, the component of Anthropic's GL Reconciler managed-agent template (GitHub repository anthropics/financial-services) that handles counterparty and custodian statements, which may carry adversarial instructions.